**Would Claude feel natural in a conversational app?**

*First project here! I'm building a study companion that people talk with, and I'm worried an API model will sound flat and robotic. What kind of app does Claude's style fit?*

A conversational companion is a good match. Current Claude models, meaning Claude Fable 5.2, Claude Opus 5.6, Claude Sonnet 5.6 and Claude Haiku 5.5, give engaging responses, and Anthropic describes that quality as suited to applications needing rich, human-like interactions. A study partner that holds a back-and-forth with a learner falls in that category.

Should some parts of your app call for brief replies instead, such as quick flashcard checks, you can steer the length through prompt engineering, which means shaping the instructions you give the model so that its output fits what you want.